Output shape is the form in which a Claude flow delivers its result: text, JSON, a tool trajectory or a file. It should be established before an eval of that flow is built. The place to find it is the code of the entry point, which is the function, endpoint or script that takes a user input and produces the output that matters. The same reading also identifies the model, provider, system prompt and tools.